**Upgrade checklist: taking a C# project to `claude-opus-5-6`**

Work through these four items when you point an Anthropic C# SDK project at `claude-opus-5-6`.

1. **Look up the model ID.** The Models API fetches one model by its identifier:

```csharp
var one = await client.Models.Retrieve("claude-opus-5-6");
```

2. **Remove prefill.** Prefill means ending the input with an `AssistantMessageParam` so that the reply continues from your text. Opus 4.6 and later don't support it, and the request returns a 400. The same holds for Fable 5/5.1/5.2, Mythos 5/5.1/5.2, Sonnet 4.6+ and Claude Haiku 5.5. Search the code for trailing assistant messages and replace them with structured outputs, set through `OutputConfig.Format`.

3. **Drop long-output beta headers.** Output of 128k tokens is native on Claude 4+ models. An `output-128k-*` header is unnecessary, and so is the beta namespace. Keep the request on `client.Messages`, use the streaming path, and set the limit:

```csharp
MaxTokens = 128000,
```

4. **Opt in to refusal fallback.** A fallback lets another model serve a request that the first one declined. For `claude-opus-5-6`, add these properties by default; they belong on a `client.Beta.Messages` call:

```csharp
Fallbacks = new Default(),
Betas = ["server-side-fallback-2026-07-01"],
```

The advice also covers `claude-opus-5-5`, `claude-opus-5`, `claude-fable-5-2`, `claude-fable-5-1`, `claude-sonnet-5-6` and `claude-sonnet-5-5`. Confirm the platform first, because this server-side feature is documented only for the Claude API and Claude Models on Google Cloud (Anthropic managed).

Items 3 and 4 differ on betas: long output needs none, while server-side fallback needs both the beta call and the flag.